# Questions and answers on setting up the claude-quickstarts Vercel sandbox demo

**What has to be on my machine?**
The Vercel self-hosted sandbox demo in Anthropic's claude-quickstarts repository calls for Node 20+, the Vercel CLI installed with `npm i -g vercel`, version 2.0 or later of the `ant` CLI, and `jq`.

**How does `ant` authenticate?**
Either run `ant auth login` one time or have `ANTHROPIC_API_KEY` exported in the shell.

**Where do the demo agent and the self-hosted environment come from?**
Both are declared in `managed-agents/self-hosted-sandboxes/webhook-demo/`, the agent in `agents/webhook-demo.md` and the environment in `environments/webhook-demo.yaml`. Running `ant apply .` there shows a plan, and nothing is created until you approve it. The resulting IDs are recorded in `claude-lock.json`.

**I already ran `ant apply .` for another webhook-started provider. Do I repeat it for Vercel?**
No. That directory is common to all five webhook-started providers, and the command is run once regardless of which one you deploy.

**Which values does the Vercel project need for its first deploy?**
Three, each set with `vercel env add` after `npm install` and `vercel link` in `vercel/`: `ANTHROPIC_ENVIRONMENT_ID`, `ANTHROPIC_ENVIRONMENT_KEY`, and `ANTHROPIC_WEBHOOK_SECRET`, which can be any placeholder for now. `vercel deploy --prod` follows.

**Does the environment key travel into the Sandbox?**
By default it does not, and it remains in the Vercel Function. An agent able to run arbitrary bash can read whatever its Sandbox contains, so the Sandbox receives only the work item's per-session `secret`.

**What if that secret leaks?**
The sessions token it contains is limited to the one session, so it cannot be used to claim another session's work.